**Q: Convex connector for Claude: how many tools, and what are they called?**

Four. The Convex connector in the Claude marketplace exposes these tools:

```
start_convex_app
add_convex_to_existing_project
get_convex_scaling_guidance
get_runbook
```

`start_convex_app` is for beginning a new Convex app, while `add_convex_to_existing_project` covers bringing Convex into a project that already exists. `get_convex_scaling_guidance` handles scaling topics such as indexes and pagination, and `get_runbook` retrieves the complete Convex setup guide or one section of it. All four supply official Convex guidance for full-stack JavaScript and TypeScript applications, returned as instructions and reference material.